Claude's diagrams, charts, and interactive visuals are generated using HTML and SVG. Those two formats are what Claude uses when it builds a visual directly in a conversation, a beta feature on Claude web and desktop. The method differs from that of image-generation tools: Claude does not generate photos or illustrations as they do, and its HTML and SVG output can be interacted with and adjusted.